Zoom Realtime Media Streams (RTMS) lets a developer configure five media types, as listed by the zoom-rtms skill in the Zoom plugin for Claude: audio, video, transcript, chat and screen share. They are covered in the skill's `references/media-types.md`. For troubleshooting, the skill names three common issues, which are connection problems, duplicate webhooks and missing data, and it directs readers to `troubleshooting/common-issues.md` for them.